**My scanned-looking form mostly extracts fine, but the round checkboxes don't show up. Does Anthropic's pdf skill have a plan for that?**

It does. The FORMS.md guide of the pdf skill in the anthropics/skills GitHub repository describes a "Hybrid Approach: Structure + Visual" for PDFs that have no fillable form fields. It applies when structure extraction, which pulls labels and form elements out of the PDF itself, works for most fields but misses some of them. The guide gives circular checkboxes and unusual form controls as examples. Round checkboxes slip through because the extraction detects only square rectangles as checkboxes, so those fields have to be found by visual analysis of page images.